Tom teaches high school chemistry and plans to retire in about three decades. A small rental looks acceptable in its first year, but his real question is how it performs if he keeps it until he stops working.

The BiggerPockets plugin for Claude offers multi-year projections for this kind of long view. They show how a real estate deal pencils out over a 30-year hold, so Tom can look beyond the headline numbers, such as monthly cash flow and cap rate, to the whole ownership period. The projections are optional, an addition to the deal calculators' standard results.

To get them, Tom adds the BiggerPockets plugin to Claude and signs in with his BiggerPockets account. The deal calculators, including the buy-and-hold rental calculator suited to his plan, require BiggerPockets Pro or an active free Pro trial.